**Letting Claude Desktop accept logins from two or more organizations**

A company with several Claude organizations can restrict Claude Desktop sign-in to that set through a system policy, which Team and Enterprise plan administrators can deploy. The administrator writes the organization UUIDs as a JSON array:

```
["<uuid-1>","<uuid-2>"]
```

That JSON text has to be stored as one string value. The policy key that holds it is `forceLoginOrgUUID`, and login fails for an authenticated account outside every organization it names.